**Q: I worry that something in our demand letter could be turned against us later, or could accidentally close out a different claim. Does the claude-for-legal /demand-intake skill check for that?**

Question 14 of its strategic block addresses both worries under the heading of admission and accord-and-satisfaction risk. It asks whether anything in the letter could later be characterized by the counterparty as an admission of fact or liability. It also asks whether the demand risks inadvertently satisfying, or purporting to accept, a separate claim.

To illustrate accord and satisfaction, the skill notes that cashing a check marked "payment in full" can end a disputed debt. The strategic block is asked when the demand is material or when you run /demand-intake with `--full`.